Zero Data Retention (ZDR) does not cover Claude Managed Agents, the beta feature on the Claude API and Claude Platform on AWS. One case is excepted: self-hosted Managed Agents under Legacy ZDR. A Managed Agents session is a stateful resource, and the transcript it produces remains stored until you delete it.